Drafting a comment letter and deciding whether to file it both remain with an attorney in the workflow of Anthropic's regulatory-legal plugin, found in the claude-for-legal repository. Watching what happens after the comment stage is handled elsewhere too: users follow the rulemaking through `/regulatory-legal:reg-feed-watcher` once a decision is filed. All three tasks are stated exclusions of the `comments` skill, whose role is to surface open comment periods and track the decisions on them.